**I'm porting a chatbot to the Claude API and was about to write a helper that prunes Claude's earlier reasoning from the message list. Is that my job?**

No, skip the helper. When Claude thinks before answering, the response includes thinking blocks. If you send those blocks back in later requests, the model decides which ones stay in the context, and you don't have to remove any yourself. What stays depends on the model. Claude Opus 5.5, for example, keeps thinking from all earlier turns by default, while Claude Haiku 4.5 keeps only the turn in progress. If a model's default doesn't suit your chatbot, thinking block clearing is the feature that changes it.